Not sure whether your code alters earlier turns of a conversation? Find out before moving to Claude Fable 5.2, where a request that fails the API's prefix check, which looks for changes ahead of a thinking block, returns a 400 error. If your code constructs `messages` on its own, open the Claude Fable 5.2 and Claude Mythos 5.2 migration guide and run the test in its prefix check section.